**The search works, but it returns only numbers**

Diego maintains a help tool for a bicycle shop's repair manuals. His similarity search runs without errors, but every result is a long array of decimals, and he has nothing readable to hand to the language model.

The cause is that he saved only the embeddings, the numerical vectors that represent each chunk of text. In a vector database used for RAG (Retrieval-Augmented Generation), the original chunk text should be stored alongside each embedding, because arrays of numbers are not useful for generating responses. The Claude Academy course "Claude with Amazon Bedrock" passes the text as metadata to its custom Python `VectorIndex` class:

```python
store = VectorIndex()

for embedding, chunk in zip(embeddings, chunks):
    store.add_vector(embedding, {"content": chunk})
```

With the source text stored this way, Diego can immediately use the retrieved chunks as context for the language model.